Step four is where a wedding photographer's workflow agent gets stuck. It collects client selections from a web gallery without trouble, but it then has to open an installed photo editor and run an export from that program's menus.

The first three steps suit the browser use tool (`browser_toolset_20260801`), which lets Claude navigate, read and interact with webpages in a browser that the application runs. It is the right pick when a task stays inside webpages. An installed editor is not a webpage, so step four has left the browser. For that, Claude Platform offers the computer use tool, which gives Claude control of a full desktop and works through screenshots and coordinates alone, without the page structure (accessibility tree, elements, forms and tabs) that browser use provides. If the developer includes both tools in a request, each one has its own token costs.